**Q: We push managed settings to devices for the Claude Code CLI under Claude for Government. `permissions.defaultMode` seems to be ignored and `proxyAuthHelper` no longer runs. What changed?**

Look at whether your organization's **Config** page has a **Claude Code** section. For organizations without one, release 2026.11.24.1 made a breaking change to the Claude Code command-line tool, in three parts:

- After sign-in, it no longer contacts `api.anthropic.com` before it fetches a web page.
- It stopped running helper commands such as `proxyAuthHelper`.
- It ignores keys such as `permissions.defaultMode`, `modelPicker`, and `policyHelper` in your devices' managed settings.

Those names are examples rather than a full list. Both of your symptoms fit an organization with no **Claude Code** section.